Each supplier quote that a procurement agent retrieves should change what it does next: a high price means asking another vendor, and a long lead time means checking stock elsewhere. The developer wants Claude to pause and reason after every quote before choosing the next lookup.

Interleaved thinking provides this on the Claude API. It lets Claude think between tool calls, including after it receives tool results. Without it, Claude does no additional thinking until the next `user` message.

How to obtain it depends on the thinking mode. A request that uses adaptive thinking, in which Claude determines its thinking allocation dynamically, gets interleaved thinking automatically. With manual extended thinking, support varies by model, so the developer must check her model first. In either mode, she returns the entire unmodified thinking block, signature included, with the tool results it accompanies.